An answer that looks complete yet rests on partial information is one symptom of a badly chosen setting on Claude Platform: Claude quit before gathering enough evidence, called fewer tools, perhaps answered from the first search result instead of the third, and skipped its own check. The opposite symptom is over-thinking, with extra cost, extra latency and sometimes a worse answer, because deliberating helps only while evidence remains to be found. Anthropic's article on reducing cost with Claude Platform attributes the first to effort set too low and the second to assuming that higher effort is always better.